Unity Catalog (UC) Functions are custom Python or SQL functions that an organization creates in Databricks for specific calculations, data transformations or API integrations. Claude can execute them through the Databricks integration's Functions Server connector, and doing so provides consistent calculations from one analysis to the next. For that reason, organizations using Claude with Databricks should consider adding UC Functions that calculate their standardized metrics, such as a customer health score the company has defined.